Where does the credential for an MCP server go in Claude Managed Agents? Not on the agent. Someone holding an access token for a server might look for a spot beside the URL in the agent's server declaration, called `MCPServers` in the Go SDK, but authentication is not placed there. The right container is a vault: a credential store created in Go with `client.Beta.Vaults.New`, filled with `client.Beta.Vaults.Credentials.New`, and attached to a session by its ID.